**The `[CLI_UNRESPONSIVE]` code in Claude Desktop**

`[CLI_UNRESPONSIVE]` is a code that can appear in square brackets in a remote setup failure message in Claude Desktop. A remote setup failure, such as `Remote setup failed`, means that the SSH login worked but Desktop couldn't copy Claude Code to the remote machine or start it there. For this code, wait a minute, then try again. If the message returns, send the machine's administrator the full message with its code, along with Desktop's logs.